**New to the Claude Code VS Code extension. What's the little clock in the box where I type?**

That icon in the chat panel's prompt box is the prompt cache clock. It estimates how much time your conversation's prompt cache has left before it expires. The prompt cache is what lets the API reuse the conversation history it already processed. The countdown starts from the cache's lifetime, either five minutes or one hour, and restarts with each response that uses the cache.

Don't treat a running clock as proof that your next message will hit the cache. Apart from compaction, actions that invalidate the cache don't reset the clock, so it can keep counting down after such an action.